**Worked example: reading a Page 1 bullet in the initiating-coverage template**

In the initiating-coverage skill of Anthropic's `anthropics/financial-services` repository, the report template treats Page 1 as the most important page of an equity research initiation report. It is an "Investment Update" or "Company Update" in the institutional format of professional equity research firms, not a traditional executive summary. Its main content includes 3-4 detailed bullets, of which the fourth is optional. The template gives this sample about a company it calls Acme Health:

```
■ **Vertical SaaS leadership and regulatory moat should enable $50bn+ TAM by 2030.**
Deep domain expertise in healthcare IT, strong customer retention (95%+ net revenue retention),
and cross-sell capabilities have driven Acme Health's market expansion. With the healthcare IT
market expected to reach $50bn+ by 2030, Acme Health is well-positioned to capture share given
its regulatory moat and high switching costs. Management has indicated that 70% of current
revenue comes from enterprise hospital systems, suggesting strong product-market fit.
```

The sample shows each structural rule. It starts with the ■ character, the required bullet mark. A bold topic header follows and states the main point, here a claim about TAM (total addressable market). Three sentences of explanation come next, within the required range of 3-5, and each contains a specific number: 95%+, $50bn+ and 70%. The template asks that the explanation supply specific numbers, comparisons and analysis.

Three style instructions apply to the wording. Claude is told to lead with numbers and quantification where possible, to be specific and concrete, and to write "vs." instead of "versus". The Acme Health bullet uses neither form, but any bullet that sets one figure against another with that word should use the abbreviation.